Anthropic's OpenAI-compatible API endpoint launched on February 27, 2025, as a way to test Claude models in existing OpenAI integrations. Three things had to change in the integration: the API key, the base URL and the model name. The endpoint was a compatibility layer, and its stated coverage was core chat completions functionality.